**Questions and answers: configuring tool entries in Claude Managed Agents**

*How do I describe a tool that my own application runs?*
Add a custom tool to the agent's `tools` array. It carries a type, name, description, input schema and permission policy object:

```json
{
  "type": "custom",
  "name": "get_weather",
  "description": "Fetch current weather for a city.",
  "input_schema": {
    "type": "object",
    "properties": { "city": { "type": "string", "description": "City name" } },
    "required": ["city"]
  },
  "permission_policy": { "type": "auto" }
}
```

*My agent connects to an MCP (Model Context Protocol) server. Can it be limited to a few of that server's tools?*
Yes. On the `mcp_toolset`, the entry granting access to the server, combine `default_config: {enabled: false}` with `configs: [{name, enabled: true}]`. Tools start disabled, and the ones you list are switched on.

*Does each MCP `configs` entry need a `type`, as the custom tool above has?*
No, such entries have no `type` field. They are limited to `name`, `enabled` and `permission_policy`, where `name` is the server's own bare name for the tool. The web settings available to `web_search` and `web_fetch` in the agent toolset have no place there either.

*How do those MCP tools get credentials?*
From a vault, attached when you create the session: `{"agent": "agent_abc123", "environment_id": "env_abc123", "vault_ids": ["vlt_abc123"]}`. A credential in the vault is bound to one MCP server URL, and Anthropic finds the right credential for each server by matching on that URL.